When 126 records match, the rows for exact matches and normalized matches must sum to 126, and each row must in turn equal the total of its own classes. Anthropic's Claude for Manufacturing plugin uses this example to show how subtotals are reconciled inside the figures block, the table of computed values that precedes a report's prose. If the arithmetic fails, the skill corrects the table first and writes no prose from it until then. The requirement is the third condition of the computed-figures rule in `computed-figures.md`.